# Before and after: behavior changes in Claude Code 2.1.273

Several entries in Claude Code 2.1.273 replaced one behavior with another. The table compares them, and the notes add the conditions.

| Area | Earlier behavior | In 2.1.273 |
|---|---|---|
| Bash lines the permission checker can't analyze | Checked against Read and Edit deny rules since 2.1.268 | That check was reverted |
| `time -p make build` | Denied | Prompts again |
| Removing a field from an artifact's database document | Whole document rewritten | An update can remove a single field |
| Artifact publish whose connection drops after reaching claude.ai | Failure or a duplicate version | Re-sent safely |
| Claude Tag and related public channels | Watched only when asked | Claude starts watching on its own |
| Code Review comment on a second affected location | A cut-off stub | A full sentence stating that location's issue |

**The permission revert.** The Bash lines in question include those using `eval` and `env -C`. Version 2.1.268 had introduced the deny-rule check on them, and 2.1.273 took it back out.

**Claude Tag.** In this Slack product, an incident channel that a conversation depends on is one kind of public channel Claude may begin to watch.

**Code Review.** Suggested fixes improved as well. When other code depends on the behavior being changed, the suggestion says what the fix must keep working.

**Auto mode.** A default also shifted on Bedrock, Vertex and Foundry, where auto mode was changed to use the local classifier, "for now" in Anthropic's wording. The platform's server-side classifier remained available through `CLAUDE_CODE_AUTO_MODE_SERVER=1`.